**Grading a file that a Claude Code plugin produced**

When a plugin's real output is a file, an eval should inspect that file's contents as they stand after the run. Format matters for `llm` graders: the judge model views PNG, JPEG, GIF, and WebP as images but rejects other binaries, `.pptx` and PDF included. A slide deck therefore has to be rendered to an image or written out as text, and that version is graded. Point the grader at the single workspace file with `{ source: file, path: <path> }`, under `focus` for `llm` or `target` for `regex`. `claude plugin eval` needs Claude Code v2.1.269 or later.